An intern at a landscape photography agency has a seat on the company's Claude Team plan and is building a caption writer on the Claude API. She asks whether she can claim the plan's included API credits herself while her manager is away.

A seat alone isn't enough, because claiming takes two roles held by one person. On the Claude plan side, a Team plan requires the Primary Owner or an Owner; on Max or Ultra, only the subscriber can claim. On the Claude Console side, that same person needs the Admin or Billing role in the organization being linked.

The intern therefore needs one of the plan's owners to make the link. The agency has no Console organization yet, which isn't an obstacle: the owner can create one at platform.claude.com first, or create one during the claim flow on claude.ai.